**Q: I'm new to the Zoom Video SDK on Windows. How does my C++ code find out that someone started or stopped sharing their screen?**

Derive a class from `IZoomVideoSDKDelegate` and override `onUserShareStatusChanged`. The callback receives a share helper, the user, and a share action, the object that represents one specific share stream. The example in the Windows Video SDK guide of the Zoom plugin, a partner-built Claude plugin in Anthropic's knowledge-work-plugins repository, begins this way:

```cpp
void onUserShareStatusChanged(
    IZoomVideoSDKShareHelper* pShareHelper,
    IZoomVideoSDKUser* pUser,
    IZoomVideoSDKShareAction* pShareAction) override 
{
    if (!pShareAction) return;
    
    ZoomVideoSDKShareStatus status = pShareAction->getShareStatus();
    ZoomVideoSDKShareType type = pShareAction->getShareType();
    // ...
}
```

It returns early when `pShareAction` is null. Otherwise it reads the status with `getShareStatus()` and the type with `getShareType()`, and then switches on the status to decide whether to subscribe or unsubscribe.